A consultant named Aiko is about to run a security pass over a client's decades-old inventory system. She wants to know whether the findings get challenged before they reach her, and whether a teammate's older Claude Code installation can do the same work.

She is using Anthropic's Code Modernization plugin, and the answer depends on the Claude Code build. On builds that have the Workflow tool, five steps run as scripted multi-agent jobs that verify findings adversarially: `extract-rules`, `harden`, `assess --portfolio`, `reimagine` and `uplift`. Her security pass, `harden`, is among them, so on such a build its findings go through that verification.

Her teammate does not have to configure anything for the steps to run. Older builds of Claude Code fall back to plain subagents automatically, in place of the scripted multi-agent jobs.